`tabStops` is a Paragraph property in the `docx` JavaScript library: an array of `{ type, position }` objects that define tab stops. The available tab types are `LEFT`, `CENTER`, `RIGHT` and `DECIMAL`, and the text separates its segments with `\t`. In the resume-generator demo of anthropics/claude-agent-sdk-demos, the `docx-js.md` tutorial sets positions as fractions of `TabStopPosition.MAX`:

```javascript
new Paragraph({
  tabStops: [
    { type: TabStopType.LEFT, position: TabStopPosition.MAX / 4 },
    { type: TabStopType.CENTER, position: TabStopPosition.MAX / 2 },
    { type: TabStopType.RIGHT, position: TabStopPosition.MAX * 3 / 4 }
  ],
  children: [new TextRun("Left\tCenter\tRight")]
})
```